**Is Linked billing on Claude Platform stable enough to treat as a fixed contract?**

*We're planning a launch around a Linked billing app, so customers' organizations pay for the Claude API requests we bill to them. Can I assume the endpoints are frozen?*

No. Linked billing apps are part of Claude Platform OAuth, which is a Beta Service. That means prerelease software, provided under your agreement with Anthropic (such as the Commercial Terms of Service) and the Service Specific Terms. Its endpoints, parameters and behavior can all change while the beta runs, and Anthropic states that it might not be suitable for production use. For your launch plan, allow for the possibility that the integration you build now will need updating during the beta.